Tokens from terminal login to a self-hosted Claude Managed Agents server expire, and the developer then repeats the login:

```bash
./cma-server-admin login https://cma.example.com
```

An administrator can have the `ant` CLI handle renewal instead of the developer. The change is one more value in the `login_scopes` list of the identity provider's issuer entry in the settings file, and that value is `offline_access`.